**How the latency search and the hill-climb loop divide the work**

The latency search is the method for making a Claude-powered app faster. It measures model, effort and thinking together, then tries the remaining changes in combination on the best of those settings. An eval hill-climb loop, which applies one change per round, has no way to test combinations. The loop still contributes two things: its saved state, and rounds of prompt-text improvement once the search has fixed the model and effort.